**`rate_limits.list()` and `workspaces.rate_limits.list()` (Claude Admin API, Python)**

`client.beta.organization.rate_limits.list()` returns the rate limit report for an Anthropic organization and accepts the optional filters `model` and `group_type`. Its workspace counterpart, `workspaces.rate_limits.list()`, takes a workspace ID and reports on that workspace alone.

```python
client.beta.organization.rate_limits.list(model="claude-opus-5-6")
client.beta.organization.workspaces.rate_limits.list("wrkspc_...")
```

Both lists support pagination, so page them like the other list endpoints instead of assuming one response. They are in Python SDK releases from August 26, 2026 on.